The `github-actions` issuer below is an `anthropic_federation_issuer` for GitHub's OIDC issuer, declared with the Anthropic Terraform provider for the Claude API. Its signing keys come from OIDC discovery. Don't create it if your organization already has an issuer for GitHub Actions: import that one into Terraform and set `name` to the name it has. Should that issuer back a rule with the `org:admin` scope, later changes to it are made in the Claude Console.

```hcl
resource "anthropic_federation_issuer" "github" {
  name       = "github-actions"
  issuer_url = "https://token.actions.githubusercontent.com"
}
```